A graduate student plans to start a protocol drafting run, leave for the afternoon, and return to a finished statistics section.

That plan will not work for Step 4 of the clinical-trial-protocol skill in Anthropic's anthropics/healthcare repository, because its sample size calculation is interactive and requires user input. The step asks the user for statistical parameters and runs the calculator script `scripts/sample_size_calculator.py`; for a continuous endpoint, one requested value is the expected effect size. She should stay available to answer those questions.

She may also notice that this step writes only part of the protocol. Step 4 stays within output token limits, the cap on how much text is produced at once, by focusing on Sections 8-11 only. The earlier sections come from Steps 2 and 3, and Step 5 concatenates everything.